**Q: My understanding is that I can interrupt Claude mid-task when it's driving my desktop, and that it checks with me before opening a new app. Do I have that right?**

Yes, on both counts. With computer use in Claude Cowork and Claude Code, where Claude points, clicks and navigates your screen to carry out a task, you can stop Claude at any point. Anthropic also says that Claude will always request permission before accessing new applications, so a task that moves into an application it hasn't accessed yet should bring a permission request. Anthropic presents these two controls alongside its automatic scanning of model activations as part of the feature's safeguards.